**Exercise: read three failed runs**

Every trigger attempt of a scheduled deployment in Claude Managed Agents (beta, `managed-agents-2026-04-01`) writes a deployment run record. A failed one has an `error` whose `type` says why no session was created. Suppose this Python SDK loop is run for three deployments:

```python
for run in client.beta.deployment_runs.list(deployment_id=deployment.id, has_error=True):
    print(run.created_at, run.error.type, run.error.message)
```

Deployment A shows one `session_rate_limited_error`. B shows `session_creation_rejected_error` at every occurrence, because its runs can't have async tools. C shows `environment_archived_error`.

**Questions.** Which deployments are now paused? What does each need? Could another `error.type` appear?

**Answer for A.** It is still on schedule. The rate-limited trigger was logged at once and not retried, and the next attempt comes at the next occurrence. This error concerns session creation only. Rate limits on API calls made inside a running session are dealt with by the session itself.

**Answer for B.** It is not paused either. Since the failure keeps recurring, update the deployment with `async_tools: {type: "disabled"}`.

**Answer for C.** It is paused. The same happens with `vault_archived_error`, `vault_not_found_error` and `agent_archived_error`, the last of which signals an archived subagent. C needs its resource fixed or replaced, followed by an unpause.

**Other types.** Yes. A failed run can also report `unknown_error`, so code that branches on `error.type` should have a case for it and should print `error.message`.